When a reply arrives laid out just the way you like, you can ask for that layout in future replies. When you need to grasp something fast, you can request a timeline or chart. You can also spell out which items are urgent, the reasons, and which ones can be left for later. Direction like this is worth giving because of Claude Duet's memory, which lets the proactive agent become better fitted to you as your feedback accumulates.